**Q: A vendor gave us the address of their remote MCP server. A teammate says to start with the SDK's MCP helpers. Right starting point?**

Probably not, if all you want is for Claude to call that server's tools. The MCP connector on Claude Platform connects Claude to remote MCP servers so it can call their tools, and you run no MCP client of your own.

The client-side MCP helpers are meant for the opposite setup, where you do run the client. They are SDK helpers that convert between MCP types and Claude API types. Typical reasons to run your own client are local servers, MCP prompts or MCP resources. If none of those apply to the vendor integration, the connector is the better match.